Whether setup of Anthropic's claude-for-legal corporate-legal plugin begins, resumes or is skipped depends on the condition of its config file, CLAUDE.md. A fully populated file, with neither placeholders nor a pause comment, means no setup without `--redo` or `--module [name]`. Leftover `[PLACEHOLDER]` markers with no pause comment lead to a choice between starting fresh and picking up at the placeholders. The comment `<!-- SETUP PAUSED AT: -->` prompts an offer to continue from the paused section, and a missing file launches the interview. The cold-start-interview skill calls this test its cold-start check.